The first slice of a library's lending system has been rewritten, tested and reviewed, and the developer, Ines, asks what she should run now.

After the code-modernization plugin's `modernize-transform` command finishes a module, the next step depends on the modernization brief, the file `analysis/$system/MODERNIZATION_BRIEF.md` that lists phases and their modules. If the phase has modules left, the next step is the brief's next module. Ines can run the transform command with the module left empty: Claude then takes the first module of the earliest `transform` phase that has no `TRANSFORMATION_NOTES.md` yet and says which it picked. When the phase is done, the next step is:

```
/code-modernization:modernize-harden $system
```

She replaces `$system` with the name she has used for the lending system.